A `503` from a server pod's readiness probe means your load balancer should skip that pod. This applies to self-hosted Claude Managed Agents on Kubernetes when the load balancer connects straight to the pods, bypassing the `cma-server` Service, which would otherwise restrict traffic to ready servers for you. Configure such a load balancer to check every pod individually, using the path `/cma-server/readyz`.